**The two `type` strings of the tool search tool**

Two type strings identify the tool search tool in a Claude API request, and each sets how Claude words its catalog searches. With `tool_search_tool_regex_20251119`, Claude constructs regex patterns. With `tool_search_tool_bm25_20251119`, it writes natural language queries. Model support is the same for both: Claude 4.5 and later.

```json
{
  "type": "tool_search_tool_bm25_20251119",
  "name": "tool_search_tool_bm25"
}
```

The entry above goes in the `tools` list and selects the BM25 variant.